**Acting on a `/skill-doctor` report**

`/skill-doctor`, a command in Claude Code v2.1.252 or later, shows the context cost and usage of your skills and says where to turn off the ones that have never been invoked. When you work through its report, look at the skills for which it names a place to turn them off, and begin with those that have the highest context cost. Each listed skill adds to context on every turn, so the costliest ones return the most when removed.